**Q: Most Zoom Rooms API scopes seem to come in admin and master pairs. What are the master scopes for reading sensor data and for the virtual controller URL?**

None are listed for those two endpoints. The partner-built Zoom plugin in Anthropic's knowledge-work-plugins GitHub repository includes a granular OAuth scopes reference, and it shows only an `:admin` scope for each:

```
zoom_rooms:read:sensor_data:admin
zoom_rooms:read:virtual_controller:admin
```

The first is for Get Zoom Room sensor data, and the second is for Get Zoom Rooms virtual controller URL. The virtual controller endpoint appears on two rows of the Zoom Rooms table, but both rows give the same `:admin` scope, so no `:master` variant is shown for it.